**Explicit handle declaration and MCP orchestrators**

Explicit handle declaration is a possible future addition to the Model Context Protocol (MCP), described in SEP-2567 (created 2026-03-11) but not included in it. A state handle is a server-minted ID, such as `basket_id`, that refers to state shared across tool calls. If handles were declared, agent orchestrators could identify which values are live state without parsing tool descriptions. The SEP gives three purposes for that knowledge: compaction, hand-off and cleanup.